**Two buckets, one workspace: can I split Sealed Safety Data from Transcripts?**

On the Data retention page in the Claude Console I picked bucket A for one dropdown and bucket B for the other. It saved, so I assume it works?

**Answer:** A successful save doesn't prove that. On Claude Platform, with Enterprise Frontier Safeguards (EFS, in beta), open the workspace's Data retention page and select the same bucket under **Safety Case and Transcript storage** and under **Sealed Safety Data storage**. A different bucket might not receive Transcripts and Safety Cases even though the save went through, so set both to one bucket that can receive them. Anyone whose page lacks **Safety Case and Transcript storage** while the **Enterprise Frontier Safeguards** card is selected should contact their Anthropic account team.